**I withdrew a tool from Claude a few turns ago with `tool_removal`. Is it gone for good, or can I bring it back?**

You can bring it back. A `tool_addition` block re-offers a tool that an earlier `tool_removal` block withdrew:

```json
{
  "role": "system",
  "content": [
    {"type": "tool_addition", "tool": {"type": "tool_reference", "name": "get_weather"}}
  ]
}
```

This follows the general pattern of mid-conversation tool changes in the Messages API. Declare the full tool set in `tools` up front and never edit that array, then offer tools with `tool_addition` and withdraw them with `tool_removal`. The feature is in beta: send `inline-tools-2026-09-15` or `mid-conversation-tool-changes-2026-07-01`, depending on your platform, and use a model that supports mid-conversation system messages, such as `claude-opus-5-6`.